**Browser tool use blocks, such as `BetaBrowserReadPageToolUseBlock`**

`BetaBrowserReadPageToolUseBlock` is one of the tool use blocks for browser tools in the Claude Platform's beta Messages API, and the blocks for `read_network`, `right_click` and `screenshot` share its layout. Each has `type: "tool_use"`, an `id` string matching the pattern `^[a-zA-Z0-9_-]+$`, an `input` object, a `name` equal to the tool's name, and `toolset_name: "browser"`.

```json
{
  "type": "tool_use",
  "id": "call_6",
  "input": { "depth": 15 },
  "name": "read_page",
  "toolset_name": "browser"
}
```